# How to check that agent view respects your Claude Code configuration

These checks apply to Claude Code v2.1.257 and later. Agent view is the research-preview screen for background sessions. You open it with `claude agents`, or by backgrounding a session with `←`.

**1. Set the permission mode per directory.** Configure `permissions.defaultMode` for a directory whose sessions should start in a particular mode. Open agent view with `←` and dispatch a session to that directory. It starts in the directory's mode. If the directory sets none, it takes the mode of the session you came from. Version 2.1.257 introduced this order. Until then, the originating session's mode always applied, overriding what the directory configured.

**2. Rebind the right actions.** In `keybindings.json`, `Ctrl+S` corresponds to `agents:switchView` and `Ctrl+T` to `agents:togglePin`, both in the `Agents` context. `Ctrl+G` is the odd one out, because agent view takes it from the `chat:externalEditor` binding in the `Chat` context. If your changes have no effect, check the version: before v2.1.257, agent view ignored the file and these three keys were fixed.

**3. Read the `Needs input` group before approving messages.** When a background session holds a cross-session message (a message from another session) for your approval, its row shows `approve message from`, the sender's address and a name. The name is the one the sender claims. This row text also arrived in v2.1.257. On earlier versions the row moved to `Needs input` with its old text unchanged, so nothing in `claude agents` identified the waiting message or who sent it.